Ren wrote a script for a real estate office that waits for an agent to finish drafting listings. The drafts appeared long ago, yet the script keeps waiting, because it is checking for a final shut-down state that never arrives.

A Claude Managed Agents session has four statuses. `idle` means it is waiting for input or for a tool confirmation, and sessions created without `initial_events` start there. `running` means work is under way. `rescheduling` marks a transient retry. `terminated` means an unrecoverable error occurred or the session was archived.

A session that simply finishes its work goes `idle`, not `terminated`, which is why Ren's script never stops. The fix is to watch for `idle`. Because `idle` also covers waiting on a tool confirmation, the script should read the `stop_reason` carried by the `session.status_idle` event.